A backend engineer at a logistics firm has put an inventory tool behind a login and exposed it as a Model Context Protocol (MCP) server. He tells integrators in a README which login service to use, and their clients still cannot find it on their own.

Under the MCP specification 2026-07-28, a README is not the mechanism. MCP servers MUST implement OAuth 2.0 Protected Resource Metadata (RFC 9728) to indicate where their authorization servers are located. The metadata document that the server returns MUST include the `authorization_servers` field, and that field has to contain at least one authorization server. A document that omits the field, or leaves it empty, does not comply.

The engineer should publish this document from his MCP server and list his authorization server in `authorization_servers`. The specific use of that field lies outside the MCP specification, so he should consult RFC 9728 for implementation details.